A department head wants the written plan for a tiered fractions lesson in a form she can read through, complete and in order, including the number line it relies on.

The `k12-lesson-differentiation` skill from anthropics/k12-teacher-skills makes such a plan a Claude Doc when Claude Docs is available. It tells Claude to write the Docs teacher plan first, each titled with the lesson and the document's name. A Doc holds everything from that document in `differentiation.json`, the file containing the lesson's content, in the same order. A `number_line` block goes in as a picture. Claude is told to read the first Doc back before writing the rest. If a Doc can't be created, the skill has Claude make that document Design pages, the printable pages on the lesson's canvas, and not mention Docs to the teacher.